**Where `context_token_threshold` goes in Ruby**

The number that a Ruby tool runner used to pass as `context_token_threshold` has a new home under Claude API version `2026-10-21`, provided it is at least 50,000 tokens. Summarizing now happens on the server, as a beta, and the number is the `value` of an `:input_tokens` trigger. A threshold of 60,000 is expressed through these keywords of `client.beta.messages.tool_runner`:

```ruby
betas: ["compact-2026-01-12"],
context_management: {
  edits: [{type: :compact_20260112, trigger: {type: :input_tokens, value: 60_000}}]
}
```

The edit holding the trigger is `:compact_20260112`.